Claude Fable 5.2 undercuts Claude Fable 5.1 on price. All figures here are per million tokens (MTok). Input falls from $10 to $8 and output from $50 to $40. Batch pricing goes from $5/$25 to $4/$20. Cache reads drop from $0.25 to $0.20, which is 0.025x on both models. Writing to the cache on Claude Fable 5.2 costs $10 for the 5-minute duration and $16 for the 1-hour duration.